How much does turning up the thinking actually buy? The maintainer of an internal tool that resolves GitHub-style issue tickets with Claude Opus 5.5 wants reference numbers before choosing a setting. The relevant control is the Claude API's effort parameter, which governs thinking, tool calling, and self-verification. Anthropic measured Claude Opus 5.5 on its SWE-bench Pro subset, whose scores are not comparable to the public leaderboard:

| Effort | Tasks solved | Cost per task |
| --- | --- | --- |
| `low` | 87.4% | $0.11 USD |
| `medium` (default) | 92.8% | $0.21 USD |
| `high` | 95.3% | $0.29 USD |
| `xhigh` | 96.7% (a single run) | $0.74 USD |

The costs are per task, not per solved task, and each score except `xhigh` pools two runs. The maintainer should repeat the sweep on a sample of her own tickets, running each level in a separate session.